A path built from the current timestamp differs every time an eval of a Claude application runs. Items iterated in no fixed order and then passed to the model or grader can differ too, as can random choices made without a seed and a stochastic simulator whose seed is not fixed. None of these says anything about the prompt, model or configuration being tested. What they add is run-to-run variance from a non-deterministic setup.